Amara, a bookkeeping-tool developer, must describe the answer she wants from a model about each incoming email. A lunch invitation has no amount or category, so she is unsure which fields to insist on.

The Finance Email Tracker example in the email-agent demo's UI State and Components Specification (anthropics/claude-agent-sdk-demos) settles it this way. The listener, a TypeScript script that runs on received mail, passes this JSON schema to `context.callAgent`:

```typescript
schema: {
  type: "object",
  properties: {
    isFinancial: { type: "boolean" },
    confidence: { type: "number" },
    amount: { type: "number" },
    category: { type: "string" },
    type: { type: "string", enum: ["expense", "income", "other"] },
    date: { type: "string" },
    description: { type: "string" }
  },
  required: ["isFinancial", "confidence"]
}
```

Of the seven properties, just `isFinancial` and `confidence` are required. `type` is limited to `"expense"`, `"income"` or `"other"`. A result for the lunch invitation can therefore satisfy the schema without `amount`, `category`, `type`, `date` or `description`.